Usage tiers on the Claude API are assigned automatically. A usage tier is the level at which a customer's account sits, and it appears in the Claude Console alongside the customer's current rate limits. Placement in a tier requires no action from the customer. A developer who builds on the Claude API therefore has nothing to do in order to receive a tier, because the assignment happens without their involvement.